**`client.interrupt()` on `ClaudeSDKClient` (Python Agent SDK)**

`interrupt()` on a `ClaudeSDKClient` stops Claude's response partway through in the Python Claude Agent SDK and leaves the session open. A `receive_response()` loop that is reading the response ends at the interrupted response's `ResultMessage`, the message that closes a response. Send your next message with `client.query()` after that result arrives.

```python
async with ClaudeSDKClient() as client:
    await client.query("Write a 2,000-word essay on the history of the printing press.")
    await asyncio.sleep(3)
    await client.interrupt()
    async for message in client.receive_response():
        if isinstance(message, ResultMessage):
            print(message.subtype)

    await client.query("In one sentence, what is a prime number?")
    async for message in client.receive_response():
        if isinstance(message, ResultMessage):
            print(message.subtype)
```